A recording studio's mastering plugins are installed only on the computers in its back room. Its developer wants a Claude agent to work where those plugins already are.

Claude Managed Agents supports self-hosted sandboxes, where the customer runs the sandbox. The setting that makes a sandbox self-hosted is:

```
config: {type: self_hosted}
```

The setup also uses `ANTHROPIC_ENVIRONMENT_KEY`, `EnvironmentWorker.run` / `handle_item`, `environments.work.poller(drain)` and `beta_agent_toolset`.

Hosting the sandbox brings responsibilities with it. The customer owns four things: hardening, egress (outbound network traffic), key custody and trust boundaries. In the studio's case, the developer has to harden the back-room machines, decide what traffic may leave them, look after the keys, and work out where the trust boundaries lie.